**NPRMs compared with ANPRs and RFIs in reg-feed-watcher**

In the regulatory-legal plugin of Anthropic's claude-for-legal repository, the reg-feed-watcher skill logs comment deadlines for proposed rules (NPRMs) and also for two pre-rule items, the Advance Notice of Proposed Rulemaking (ANPR) and the Request for Information (RFI). Both kinds go to `~/.claude/plugins/config/claude-for-legal/regulatory-legal/comment-tracker.yaml`, but the handling differs.

*NPRMs.* For each NPRM classified at any tier above "skip", the skill extracts the comment deadline, which the Federal Register API supplies as structured data, and shows it in the output entry. The tracker entry is conditional. When comment tracking is enabled in the plugin's CLAUDE.md, the NPRM is appended with status "undecided" and assigned the default comment decision owner named in that file.

*ANPRs and RFIs.* The skill treats these as signals of a regulator's direction. They leave the law unchanged and impose nothing, so compliance impact stays at zero until a rule issues, yet their comment deadlines are real. Reviewing them is a matter of strategy. Their deadlines are logged with a type marker that lets the downstream tracker tell them apart from compliance gaps:

```yaml
item_type: ANPR
```

An RFI gets `item_type: RFI`. These items are routed to the comment tracker and not the gap tracker. The `gap-surfacer` skill uses the `comment-decision` `gap_type` for them, or declines to ingest them if the team routes them separately.

*An extra line for pre-rule items.* The digest entry for an ANPR or RFI states: "Pre-rule. Comment deadline [date]. Route to `/regulatory-legal:policy-diff` only as a pre-positioning analysis (no compliance gap yet)." That wording primes the policy-diff skill to take its compressed pre-positioning branch, where a full gap-closure diff would otherwise run.